Text from two directions can affect whether the server lets a tool call through on Claude Managed Agents (beta). One is what you send: `user.message` text and `user.define_outcome` descriptions are read as your instructions, even when the words originated with an end user, for example in a support ticket you passed along. The other is earlier tool output, which the evaluation can read and be influenced by on later calls. Both apply to tools set to the `auto` permission policy, under which the server evaluates each call.